**Q: All my code lives on a dev box that I SSH into. Can Claude Code work on it there?**

Yes, through the SSH execution environment. In Claude Code, the execution environment is the machine where Claude edits files and runs commands, and the SSH option makes that a remote machine that you can log in to over SSH. A dev box or your own VM are typical examples.

You work on that machine's code from the desktop app, in an SSH session. The desktop app is where you send prompts and see Claude's work, while the edits and commands happen on the remote machine. This differs from the Cloud environment, which uses Anthropic-managed VMs or self-hosted environments that your organization operates.